**Q: No per-task cost cap was ever set for our Claude latency search. Do the options that cost extra still get tested?**

Mostly not. In a measured latency search for a Claude API workload, paid levers (latency changes that cost more) are measured only when a cost limit per task has been named or speed at any price has been accepted. Otherwise they are priced and described, with a note such as "not tried: above your cost limit".

Pairings that could stay within the limit are the exception and can be measured. Larger models and higher effort levels are also handled differently: they get the quick first pass, because their cost per task is known only after running. Having a budget for measuring does not count as naming a limit.